**Which Google Cloud region should the customer-owned storage bucket go in? Is `us-east5` mandatory?**

It's recommended, not required. For customer-owned storage in Enterprise Frontier Safeguards (beta), which holds a workspace's Sealed Safety Data in your own bucket, a Google Cloud Storage bucket can be in any region that appears in the **Google Cloud region** list of the **Connect storage** dialog in the Claude Console. It must be a single region, not a dual-region or multi-region.

The reason for the recommendation is that Anthropic reads and writes your bucket from `us-east5`. Choosing a different supported region can affect your network transfer costs, so weigh that before you register the bucket.